**A slow data export that doesn't hold up the rest of the task**

Imagine Claude calls an export tool that your application needs minutes to finish. From December 9, 2026, on Messages API platforms and models with support, the application could respond at once with a `tool_result` block whose `status` was `"running"` and deliver the finished export later. Claude kept working in the meantime. If it ran out of things to do or say before the result came back, it called the wait tool, provided the application had listed that tool in `tools`. This mechanism is named async tools.